"Only trust these breed clubs" reads one line in a dog adoption helper's system prompt, followed by a long paragraph of sites to avoid. The developer would prefer a setting over prose. Claude Managed Agents (beta header `managed-agents-2026-04-01`) offers two kinds of list for the `web_search` and `web_fetch` entries in the agent toolset's `configs`:

- `allowed_domains` is an allowlist: the tool can reach the listed hosts and no others.
- `blocked_domains` is a denylist: the tool can never reach the listed hosts.

An entry takes one or the other, never both, and a list holds at most 64 domains. Because this helper has a short set of trusted sites, the allowlist fits, and it makes the avoid list unnecessary for that tool, since unlisted hosts are already out of reach. In Python:

```python
{"name": "web_search", "allowed_domains": ["breeds.example.com", "shelters.example.org"]}
```